Sessions in Managed Agents cannot use per-message effort. On Claude Platform, per-message effort is the beta mechanism in which a `role: "system"` message with empty `content` and an `output_config.effort` value sets a new effort level partway through a conversation, and it is offered for the Messages API on select models. The alternative for Managed Agents works at the session level: a developer who wants a given effort level overrides the agent's model settings for that session.